`credential_already_exists` and `domain_already_exists` can appear when you resend an add request after a `503` from the Claude Tag API (a Claude Enterprise beta). They show that the first attempt to add the credential or domain entry was stored, which the `503` itself doesn't reveal. Other requests are just as uncertain. A setup request's `503` has no error code, and the channel might already be set up. A resent `DELETE` that returns `404` means the resource is already gone, but for a credential, first confirm that its ID didn't change.